A user who wants to view an Answering Service Care balance and then pay it can, according to a listing in the Claude plugin marketplace, get both the balance and a secure payment link from one plugin. That link leads to the Client Portal, where the payment is made. The plugin offering this is Answering Service Care, listed on claude.com and made by the company Answering Service Care.